**`sshClientPath` pointing at an unusable program**

`sshClientPath` (Claude Desktop 1.46388.1 or later) names the `ssh` program that Claude Desktop runs for SSH remote sessions. If that program is missing, SSH connections fail. On macOS and Linux, they also fail when the program can't be run. Claude Desktop never runs another `ssh` program in its place. Windows has one exception: if the program exists but can't be started, the app's built-in SSH client can still make the connection.